**Is there an import flag on the Claude Office add-in export scripts? I can't find one.**

There isn't one, and that is deliberate. The export scripts in the claude-for-msft-365-install plugin, `export-addin-data.sh` for macOS and `export-addin-data.ps1` for Windows, do not put data back into the Claude Office add-in. The plugin's export-data guide gives two reasons. Writing into Office's storage risks damaging a setup that is working. Also, the right move depends on why the data went missing in the first place. The scripts are read only: they read Office's storage, write only to the folder you name, and never modify, move or delete anything in Office.